An insurance claims console labels each worker by looking up its agent ID. Some workers crash the lookup because they have no ID, and others look identical to helpers that the coordinator called directly.

Both kinds belong to workflow runs in Claude Managed Agents dynamic workflows (beta, header `managed-agents-2026-04-01`). A run thread's `agent` field takes one of two forms.

For an agent listed in `workflows.predefined_agents`, `agent` is that agent's snapshot, the same as on the thread of a roster agent (one the coordinator delegates to). Only `workflow_run_id` separates such a thread from a delegated one.

For an inline agent, meaning one that the workflow defines itself, `agent` has `type: "inline"` and shows the `name`, `description` and `system` that the workflow gave it. It has no `id`, `version` or `multiagent`. The console should check for `type: "inline"` and label those workers by `name`.